**Q: Besides SDK code, which files in anthropic-sdk-typescript does the generator own, and which should stay out of my commits?**

According to the CLAUDE.md in anthropics/anthropic-sdk-typescript, the generator also writes `REVIEW.md` and all of CLAUDE.md itself except the part headed "This repository's own rules." It writes workflows under `.github/workflows` as well. Contributors should avoid editing a workflow, because a change tends to conflict with the next codegen push, meaning the next push of generator output.

The same reason keeps some files out of commits. Don't commit `.stats.yml`, `scripts/mock-spec.json.gz`, or any other file that only the generator writes, since they conflict with the next codegen push.